Cache awareness for Model Context Protocol (MCP) sampling, where a server requests model output through the client, was an out-of-scope follow-up in SEP-1577 (created 2025-09-30). Among the options the SEP floated were implicit caching guidelines phrased as SHOULDs, and explicit cache points with TTL (time-to-live) semantics as in the Claude API, including its beta behavior for longer caching. The explicit approach had the advantage of being easy for at least one implementor, Anthropic. Its drawback was that, if other implementors found it hard, it was unlikely to get approval.